Before asking for a valuation of an acquisition target, Lucía, a corporate development manager, wants to know which numbers each scenario will need. The assumption table template in the dcf-model skill, found in Anthropic's anthropics/financial-services repository, lays them out. Revenue Growth (%) and EBIT Margin (%), the margin of earnings before interest and taxes, get a value for every year from FY1 to FY5. Terminal Growth, the growth rate assumed in perpetuity after the forecast, gets one value, and so does WACC, the weighted average cost of capital used as the discount rate.

```csv
BASE CASE ASSUMPTIONS (section header - merge across columns A:G)
Assumption,FY1,FY2,FY3,FY4,FY5
Revenue Growth (%),X%,X%,X%,X%,X%
EBIT Margin (%),X%,X%,X%,X%,X%
Terminal Growth,X%,,,,
WACC,X%,,,,
```

The Bear and Bull blocks in the template repeat the same rows, so Lucía's three scenarios each carry their own set.